An agent that checks inventory for one item after another makes a long run of sequential tool calls, and an agent that pulls a large order history to find a single entry fills its context window with data it will not reuse. Standard tool use on the Claude API routes all of those results through Claude's context. Either situation is a reason to have Claude compose the calls into a script that filters results first, which is programmatic tool calling (PTC).